# Worked example: planning connectors for four MCP servers on one tunnel

An engineer has an MCP tunnel in Claude Enterprise whose page shows the domain `abc123.tunnel.anthropic.com`. Four MCP servers sit behind it, each serving at `/mcp`. Since every server needs its own custom connector in claude.ai, the plan has four rows. Each URL is the route name, then the tunnel domain, then the path.

| Route | Connector URL | OAuth authorization server |
| --- | --- | --- |
| `docs` | `https://docs.abc123.tunnel.anthropic.com/mcp` | Outside the network, does not block Anthropic |
| `wiki` | `https://wiki.abc123.tunnel.anthropic.com/mcp` | Inside the network, no tunnel route |
| `tickets` | `https://tickets.abc123.tunnel.anthropic.com/mcp` | Source-IP allowlist blocks Anthropic; has a route, no split metadata |
| `builds` | `https://builds.abc123.tunnel.anthropic.com/mcp` | Inside the network; has a route and split metadata |

**`docs`** needs no special handling. An Owner adds it with the standard steps under **Organization settings > Connectors**, with **Tunnel OAuth configuration** left off.

**`wiki`** skips those steps. Its authorization server is internal and has no route, so the engineer follows the procedure to set up OAuth sign-in instead.

**`tickets`** skips them as well. A route without split metadata calls for the procedure that sets the **Tunnel OAuth configuration**.

**`builds`** gets one check first. The engineer reads `/.well-known/oauth-protected-resource` on that MCP server and finds that `authorization_servers` lacks the hostname of the authorization server's route. Sign-in can fail in that state, so the engineer edits the document as step 4 of the procedure for publishing split metadata shows. With the hostname listed, the standard steps apply.

Later, the team adds another install of the same tunnel. All four servers already have connectors, so each one is skipped and the Owner adds nothing.